**What does it mean when people say they ran Claude Code "in the cloud"? I thought it always ran on my laptop.**

It doesn't have to. Claude Code offers cloud sessions alongside local ones. A cloud session is a Claude Code session whose work happens on cloud infrastructure, not on your own computer. The code it operates on comes from your GitHub repositories, so Claude works against the repository hosted on GitHub and not against files on your disk. A local session, by contrast, is one you run on your machine through Claude Desktop, your terminal, or your IDE. Both are Claude Code; the difference is where the session executes and where the code comes from.